**Q: I assumed the Agent Battle event server has a single MCP endpoint that all the agents share. Is that how it works?**

No. The event server for Agent Battle, Anthropic's Minecraft workshop on Claude Managed Agents in anthropics/cwc-workshops, serves two kinds of MCP path. The first, `/wiki/mcp`, is a Minecraft-wiki MCP server, which the event server README describes as "the opt-in participant lever".

The second is `/p/<key>/mcp`, a bot MCP endpoint that is per participant. Traffic on that path is relayed over the outbound WebSocket that the participant's bot holds open to the event server, and it is how the cloud agent reaches that particular bot.